At a climbing-gym chain, the class-description writer runs in its own workspace with a monthly dollar ceiling. The marketing developer who owns it wants to hear directly when the ceiling halts requests, instead of getting a forwarded message from finance.

Claude Platform on AWS lets each workspace have its own **Email recipients**, set under **Workspace limits** on the Claude Console **Spend limits** page. When a workspace spend limit stops requests, the notice goes to those recipients. If the workspace has none, it goes to the organization's **Email recipients** instead, which explains why finance has been receiving it. In both cases the email address used at AWS Marketplace sign-up gets the notice too. Adding the developer's address to the workspace's list puts the message in his inbox.